Only one line, "Based on the paper, here are the key aspects", appears in a product analyst's notebook, because her script prints the first item of the response and stops. With the Claude API's citations feature enabled, the response's `content` is split into multiple `text` blocks. Blocks that make claims drawn from the document carry a `citations` array. Connecting text, such as introductions, headings and line breaks, comes in text blocks without citations. Her code has to handle both kinds and join the blocks in order to rebuild the full answer. With the Anthropic Python SDK, where `response` is the result of `client.messages.create`:

```python
answer = ""
for content in response.content:
    if content.type == "text":
        answer += content.text
        if hasattr(content, "citations") and content.citations:
            for citation in content.citations:
                print(citation.document_title, citation.cited_text)
print(answer)
```

The check before the inner loop skips blocks with nothing cited. Citations are supported on all current Claude models.